**Four Skills That Wait for Approval in Contact Manager for GoHighLevel**

Several skills in the Contact Manager for GoHighLevel plugin for Claude, made by MakeBox AI, present information first and write to GoHighLevel contacts after approval. They differ in what they show and in what they change.

| Skill | What it shows or finds | What it does after approval |
|---|---|---|
| contact-card | One contact's details, tags, owner, notes, tasks, visits, deals and last message, on one page | Adds a note |
| find-duplicates | Duplicate contacts, why they look like the same person, and a suggestion of which one to keep | Tags the others |
| fill-empty-fields | Contacts with missing or broken data: no email, phone, name, city or owner | Fills in values that the person gives |
| change-many-contacts | Old and new values for the planned change | Adds or removes tags and changes fields such as owner, city or source |

Scope is one point of difference. The contact-card skill concerns a single person, while change-many-contacts applies to one contact or to many.

The kind of edit is another. With find-duplicates, the approved action is a tag on the records that are not being kept. With fill-empty-fields, the new data comes from the user. A missing owner is therefore a case for fill-empty-fields, whereas moving a group of contacts to a different owner is a case for change-many-contacts and its old-and-new preview.